**Shifting Claude's baseline toward doing the work**

Rewording every request as a command is one way to get edits from Claude 4.6 and later models; changing the default in the system prompt is another. Useful text for this opens with "By default, implement changes rather than only suggesting them." It continues by having Claude pick the most useful likely action if intent is unclear, uncover missing details through tools and not through guesses, and work out whether something like a file edit or read is intended. Anthropic's sample places that text inside `<default_to_action>` tags.